**`Disallow: /` for Anthropic's bots**

`Disallow: /` is the robots.txt directive that blocks an Anthropic bot from an entire website. It follows a `User-agent` line that names the bot, and the rule goes in the robots.txt file in the site's top-level directory. This example blocks ClaudeBot, Anthropic's robot for collecting potential training content:

```
User-agent: ClaudeBot
Disallow: /
```

The rule needs to be added for every subdomain that the owner wishes to opt out.